SEP-2577, created 2026-04-14, explained why Roots, Sampling and Logging were the Model Context Protocol (MCP) features chosen for deprecation. A core contributor meeting had identified them as having the weakest adoption-to-complexity ratio. The proposal added that each of the three had viable alternatives outside the protocol, and that none was critical to the resource/tool/prompt interaction model that defines MCP.